Three Google products (Google Drive, Gmail and Google Calendar) lead the set of plugins that teams reach for first when connecting their tools to Claude. Microsoft 365, Canva, Slack, Notion, Atlassian, Figma and Supabase complete the group of ten. The Claude Marketplace at claude.com/marketplace gathers these plugins under the heading "Most popular."